**Unix-socket blocking restored for sandboxed commands on Linux**

Blocking of unix sockets for sandboxed commands came back to Claude Code on Linux in release 2.1.92. The fix was a packaging change that covered both distributions of the tool, npm and native. Each of those builds began to include the component the Linux sandbox uses for this, the `apply-seccomp` helper.